**Same Google gem for both clients, so are they interchangeable?**

*Both Google Cloud classes in the Anthropic Ruby SDK want `googleauth`. I figure one is an alias of the other and I can pick whichever name I like better.*

They share a dependency but serve different offerings, so choose by the offering that your project uses:

- `Anthropic::VertexClient` is for Claude Models on Google Cloud (Google managed).
- `Anthropic::GoogleCloudClient` is for Claude Models on Google Cloud (Anthropic managed). This client is in beta.

Add `googleauth` to your application in either case. Because the gem requirement is identical, your `Gemfile` won't tell you which offering an existing application talks to. Look at the class that the code instantiates, or ask whether your team signed up for the Google managed or the Anthropic managed offering.